`breakdown-diagnosis` is the skill in Anthropic's Claude for Manufacturing plugin for a machine that is down. It reads four inputs: the sensor window before the failure, the repair history including the notes technicians wrote when closing tickets, photos of what they can see, and the manufacturer's troubleshooting tree. It then ranks likely causes and gives the cheapest test that tells them apart, with safety implications always first. The skill drafts a preventive-maintenance change to stop a repeat, and its batch mode ranks every machine by how much pain it is causing.